The initiating-coverage skill, part of the equity-research plugin in Anthropic's financial-services GitHub repository, judges its Task 1 company research document partly by what a reader takes away from it. According to the skill, a successful document enables the reader to understand five things: what the company does and how it makes money, the quality and track record of the management team, the company's competitive position, the size of the market opportunity, and the key risks to consider.